At a university lab, a research engineer named Jonas is writing a Claude Code plugin that has to connect to two servers built by different colleagues. The two use different connection methods, and he worries that a guide written for one will say nothing about the other.

Both are MCP servers, so the relevant help is the MCP server integration skill in the Plugin Developer Toolkit (plugin-dev), a toolkit in the claude.com plugin marketplace for building Claude Code plugins. The skill covers four kinds of MCP server: stdio, SSE, HTTP and WebSocket. If one colleague's server uses stdio and the other's uses WebSocket, both fall within the same skill.

Jonas can load it by asking "how do I set up an MCP server?", since the toolkit brings in the relevant skill automatically when asked such a question.